Manual provisioning is the mode of Anthropic's MCP tunnel Helm chart (version 2.1.0, Claude Platform research preview) that works without programmatic access. It suits operators who would rather not set up Workload Identity Federation. Three things are absent in this mode: the chart makes no API calls, the setup component that otherwise provisions credentials does not run, and no cert-renew CronJob exists. It is selected in `values.yaml`:

```yaml
setup:
  enabled: false
```